Claude Code on the web runs cloud sessions that you open from a browser at claude.ai/code. A session keeps running after you disconnect, so the work does not depend on the browser staying open. The cloud environment is Anthropic-managed by default. This platform suits long-running tasks that need little steering along the way.